**Returning tool output to Claude and knowing when to stop**

After each Claude API response `r`, an agent records the reply and either ends or answers the tool calls. The Claude Cookbook notebook "Cost Optimization on the Claude API" (August 9, 2026) ends its Python loop when a terminal tool (one named in `TERMINAL`) is called, when no tool calls appear, or after 6 turns. In other turns, output from `execute_tool` goes back in a user message, matched to each call by `tool_use_id` in a `tool_result` block:

```python
# inside the loop, after each call
messages.append({"role": "assistant", "content": r.content})
calls = [b for b in r.content if b.type == "tool_use"]
for tu in calls:
    if tu.name in TERMINAL:
        verdict = TERMINAL[tu.name]
if verdict or not calls:
    break
messages.append({"role": "user", "content": [
    {"type": "tool_result", "tool_use_id": tu.id,
     "content": execute_tool(tu.name, tu.input)}
    for tu in calls
]})
```